A support technician is helping an employee whose Claude account "stopped searching the web" and wants to see whether she changed a personal option recently.

The Compliance API activity `claude_user_settings_updated` records a user updating personal settings:

```
GET /v1/compliance/activities?activity_types[]=claude_user_settings_updated
```

It covers a fixed list only: `account_advisor_memory_enabled`, `analysis_tool_enabled`, `artifacts_enabled`, `claude_code_pr_steward_enabled`, `claude_code_pr_steward_instructions`, `claude_code_workflows_enabled`, `cli_op_permissions_enabled`, `conversation_preferences`, `cowork_global_instructions`, `enabled_saffron`, `google_calendar_integration_enabled`, `mcp_tools_enabled`, `past_chat_search_enabled` and `web_search_enabled`. Two entries carry a condition: `enabled_saffron`, which is memory, and `past_chat_search_enabled` are recorded when saved for one organization.

Since `web_search_enabled` is on the list, a change to it is recorded. A setting outside the list can change without any record. Older events may list other settings too, so their presence in past entries does not mean that they are still tracked.